Half-finished is how a landscaping firm's developer describes his last upload: the planting-schedule plugin's files arrived, the crews cannot use its skills, and a response header seems to forbid trying again.

The Plugins API on Claude Platform returned `registration_pending`, meaning the files were stored but the skills were not fully registered with claude.ai. The recovery is to upload the same files again, even if the response has `x-should-retry: false` and even if the first version's content scan is still `processing`. After Create a version, resend the request. After Create a plugin, upload a version of the created plugin. When the new upload succeeds, go on with the version in its response.

There is a side effect. The repeat stores one more identical version, which is normally served at once, and members can then lose the plugin through content scanning.